A two-person startup wants its app to hear about Zoom events as they happen. Devon set up a server to receive Zoom's notifications, held a test meeting, and watched the logs stay empty.

These pushed notifications are webhooks. Zoom's REST API reference skill for Claude, `build-zoom-rest-api-app`, which ships in the partner-built Zoom plugin in anthropics/knowledge-work-plugins, lists the symptom "Webhooks not arriving" in its Quick Reference. Its note is short: CRC validation is required.

Devon's first step is to confirm that his server handles CRC validation, since the skill treats it as mandatory. The skill sends him to its Webhook Server example at `examples/webhook-server.md`, which covers CRC validation and the signature check. If he needs more depth afterward, the related `zoom-webhooks` skill holds the fuller webhook documentation.